Priya inherited a hotel booking assistant from a developer who left the company. Her manager mentions that the company once signed up for reserved capacity with Anthropic and asks her to write down what it covers before the summer rush.

The arrangement is a Priority Tier commitment on the Claude API. Priority Tier is the service tier whose requests the API prioritizes over all others. Each commitment has four parts, so her notes need four lines:

- how many input tokens per minute it includes
- how many output tokens per minute it includes
- how long it lasts
- which specific model version it is for

Service tiers are legacy, and these commitments can no longer be bought. Because her company already holds one, the booking assistant can keep using Priority Tier until the contract end date.